veloVI and sysVI are the last two recommendations in the quick decision tree of the scvi-tools skill, which Anthropic's bio-research plugin includes for deep learning analysis of single-cell data. veloVI is the model for RNA velocity and is covered in `references/rna_velocity_velovi.md`. sysVI is the model for strong cross-technology batch effects and is covered in `references/batch_correction_sysvi.md`.